Course outlines for a language-learning app come from a multistep agent on a Claude Haiku model. Individual lessons read well, but the sequence across a whole course is weak. The founder's first thought is to move everything to a larger model, and the projected bill gives her pause.

A middle option on Claude Platform is the advisor tool, currently in beta. Haiku remains the executor, the model that generates the work, and it consults an Opus or Fable advisor model for a plan or course correction. She should expect to pay more than for Haiku alone, but less than for switching the executor to a larger model.

In the Messages API she sends the header `advisor-tool-2026-03-01` and adds a tool with `type` `advisor_20260301`, `name` `advisor`, and the advisor's ID in `model`. The two models must form a valid pair. Since results vary by task, she should evaluate it on her own outlines.